# Comparing two sign-in routes for MCP skills in Claude Code

Claude Code can load skills that MCP servers provide, called MCP skills. How they behave differs between direct credentials for Anthropic and a cloud provider such as Amazon Bedrock.

| | API key, Console login, or long-lived token | Cloud provider |
| :- | :- | :- |
| Starting state | On | Off until the administrator turns them on |
| Connection | Direct to Anthropic, with feature flag fetching on | A separate endpoint requirement |
| Compliance settings | Can switch MCP skills off | The administrator decides instead |

**Direct credentials.** A long-lived token counts when it comes from a Pro, Max, Ultra, Team, or Enterprise plan. All three credentials share one gap: claude.ai connectors don't load, so the usable skills are those from other MCP servers. MCP skills are off for these sign-ins when the organization uses zero data retention or customer-managed encryption keys, and also when it has product feedback turned off. The connection matters too, because a custom `ANTHROPIC_BASE_URL`, `apiKeyHelper`, and `ANTHROPIC_AUTH_TOKEN` are all unsupported.

**Cloud providers.** A developer on Amazon Bedrock sees no MCP skills until an administrator enables them. The compliance-setting restrictions that apply to other sign-ins are replaced by that administrator's decision, and the provider's endpoint requirement takes the place of the connection rules above.

**What both routes share.** The model requirement is the same either way. The session has to use a Fable model, or Claude Opus 4.8, Sonnet 5, Haiku 5.5, or later.